**Questions and Answers on Block's Ambitions for AI Agents**

Block, the company behind Square, Cash App and Afterpay, uses Claude on Databricks to power codename goose, its open source AI agent. These answers draw on Anthropic's case study of that deployment.

**How much time had goose saved engineers?**
Block reported that 75% of its engineers saved 8 to 10+ hours every week.

**What was the company-wide target?**
Block aimed to save 30% of employee time through AI in 2025. Its larger goal was to move from being constrained by delivery speed to being limited only by the pace of its own innovation.

**Is saving time the whole point?**
Bradley Axen, Principal Data and Machine Learning Engineer, said it is not. In his view the ceiling sits above 100% of a person's time, since a whole team of agents can work on someone's behalf and do more than that person could alone.

**Is there an example of new work rather than faster work?**
Design offers one. Axen said designers often skipped prototypes because the barrier to entry was too high, and that the barrier had almost entirely gone. A designer can point to a web page in Figma and ask for a functioning version, then test the prototype before sharing it.

**Were customers getting these agents too?**
Block was developing customer-facing AI products while concentrating on internal productivity, and it prioritized quality before wider deployment. Internal use of goose served as a testing ground for infrastructure and design principles. Axen saw the big opportunity in having a large language model translate a person's intent into actions on Block's systems.